**What's the way to find untagged projects among the claude.ai project IDs I already have?**

Read each project's tags and look for an empty map. With the Python SDK and the Admin API beta for eligible Claude Enterprise organizations:

```python
import anthropic

client = anthropic.Anthropic()

project_tags = client.beta.organization.apps.projects.tags.retrieve(
    "claude_proj_01KGp4eZNug9ri4kE35RSppq"
)

for key, value in project_tags.tags.items():
    print(f"{key}: {value}")
```

A project without any tags comes back with `tags` equal to `{}`, so this loop prints nothing for it. Otherwise you get each tag key name, such as `team`, beside its current value. The same `retrieve` call is how you confirm that an update took effect, or inspect a project ahead of a change. Reads need an Enterprise Admin API key with the `read:project_tags` scope.